Logs can be far bigger than the part Claude needs to reason over. Using programmatic tool calling on the Claude API (code execution tool `code_execution_20260120` or newer), Claude's Python script fetches the text with a tool and narrows it down:

```python
log_text = await fetch_logs({"server_id": "srv-01"})
errors = [line for line in log_text.splitlines() if "ERROR" in line]
print(f"Found {len(errors)} errors")
for error in errors[-10:]:  # Only return last 10 errors
    print(error)
```

What gets printed is the total number of errors followed by the last 10 matching lines. This approach is called data filtering.